`azp` holds the client ID in a Microsoft Entra v2.0 token, but a v1.0 token puts the client ID in `appid` instead. The difference matters for Claude API Workload Identity Federation, where a federation rule lists the token claims it must match. A rule that matches on a claim absent from the token never passes. A rule written against `azp` therefore fails whenever the Azure workload presents a v1.0 token. The decoded `ver` claim tells you which version you have.